**How do I upgrade the self-hosted Agent Proxy binary? I can't find a separate version setting for it.**

You upgrade the self-hosted Agent Proxy by updating the Claude Code that it runs from. Every Claude Code version pins exactly one proxy version, together with that version's SHA-256 hash. When the pinned version isn't on the machine, Claude Code downloads it. When a copy's hash doesn't match the pinned one, Claude Code refuses it.

So the proxy version follows from the Claude Code version you install for the proxy. Keep the timing in mind too: a running proxy stays on the version it started with. It changes version only when it restarts, so an updated Claude Code has no effect on the proxy's version until that restart.